At an online furniture shop, a support agent built on Claude Managed Agents (beta) issues refunds through a custom tool, a function executed by the shop's Python client. One afternoon the session was interrupted while a supervisor still had the approval dialog open. She clicked approve, and the refund went out even though the call had already been closed.

The client used the simple streaming loop, whose `ask` branch looks like this in outline:

```python
approved = approved_by_user(event.name, event.input)
# send user.tool_confirmation here
if approved:
    text = call_tool(event.name, event.input)
```

Both functions are written by the developer. In this loop, an interrupt that closes a call before its tool starts does not prevent the tool from running. The fix is to move to Anthropic's reference custom tool loop for Python, which handles that case and tracks each call's state from the session's own events.